Inference hooks uses an open, webhook-based protocol with a published schema. Anthropic says this lets an organization extend its existing data loss prevention (DLP) program to Claude by pointing the feature at the same server its other tools already report to. The options Anthropic names include Netskope, Palo Alto Networks, Proofpoint, Zscaler and an AI security server built in-house. The feature launched in beta for Claude Enterprise on August 5, 2026.